**I've been passing along exactly the scopes the MCP server gives me, since I thought clients couldn't add their own. Can I add `offline_access` myself?**

You can, under certain conditions. Model Context Protocol proposal SEP-2207 (created 2026-02-04) says a client MAY append `offline_access` to the scopes it got from the resource server, meaning the MCP server, before it sends authorization requests to the Authorization Server. Your client must want a refresh token and be able to store one securely, and the Authorization Server metadata must list `offline_access` in its `scopes_supported` field. Look at that field first. The step is optional, and requesting the scope does not oblige the server to issue a refresh token. The current MCP specification remains authoritative over this historical proposal.